The Intralinks DealCentre AI MCP server, available through the Claude marketplace, has transaction-management features that depend on which side of a deal the user is on. On advisor-side deals, it supports reviewing document activity by buyers and third parties, meaning views and downloads. On buyer-side deals, it supports submitting or proposing due diligence questions.